**The experimental `tasks` feature of MCP `2025-11-25`**

The experimental `tasks` feature shipped in the core of the Model Context Protocol `2025-11-25` specification. It served as a stopgap until the protocol had an extension mechanism. With extensions formalized, SEP-2663 (created 2026-04-27, status Final) removes that version of tasks from the core protocol and moves the feature to an official extension. SEP-2663 preserves the accepted design, while the current MCP specification and changelog hold the authoritative requirements.